**Q: My request to remove a member from our organization failed. The HTTP status alone doesn't tell me much. Where does the Claude API put the specific reason?**

Look in the response body at `error.details.error_code`. The Claude API's Remove User endpoint (`DELETE /v1/organizations/users/{user_id}`) reports its endpoint-specific error codes as the value of that field. There are four of them: `cannot_remove_last_member` (400), `api_key_requester_unconfirmed` (403), `sandbox_egress_restricted` (403) and `concurrent_membership_change` (409).

Those four don't cover every possible failure. Remove User can also return the general HTTP errors that any method of the Claude API can return, so your error handling should allow for those too.